**Test plan: middleware that attaches files to other teams' Claude API requests**

**Purpose.** The middleware sits between application teams and the Claude API and handles their file attachments. Anything it rewrites alters the callers' conversation history, and those callers might be unable to see or correct the alteration, so faults need to be caught in testing.

**Background.** On Claude models with preserved thinking, including Claude Opus 5.5 and Claude Sonnet 5.6, the prefix check fails a request when thinking is invalid because earlier content changed, and a 400 error can follow.

**Setup.** Set `prefix_mismatch_behavior` to `"error"` in every case. With that value, all models with preserved thinking give the error. Each case is a conversation with at least one assistant turn that holds thinking.

**Case 1: nothing changed.** Send the history back through the middleware with one new user message. A prefix-check error points to a rewrite in the middleware.

**Case 2: re-signed link.** Attach a file by signed URL, let the URL expire, and continue with a fresh signed URL for the same file. This should pass. What the API compares is the bytes it fetched, so the new link is no change.

**Case 3: content replaced behind a link.** Attach a file by URL, overwrite it, and continue. The fetched bytes now differ, so expect the error. This case documents a pattern the middleware must avoid.

**Case 4: changeable file, sent correctly.** Repeat case 3, but send the file as a `file_id` or base64 from the first request. Overwriting the original no longer touches the conversation, and this is the required handling wherever content behind a URL can change.